A pharmacologist worries that her team's experimental drug could affect the heart's rhythm or pumping strength, and she wants the protocol to say when to act. The clinical-trial-protocol skill in Anthropic's life-sciences repository covers both in Section 8.2, in each case only if the assessment is required. For an electrocardiogram (ECG), it calls for a 12-lead ECG and a specified formula for calculating QTc, the corrected QT interval: Fridericia or Bazett. The protocol defines a QTc prolongation threshold, and the skill's example is QTc >480 ms or an increase >60 ms from baseline. For cardiac assessments, it calls for an echocardiogram or MUGA scan measuring left ventricular ejection fraction (LVEF). The protocol then defines how much LVEF decline leads to dose modification or discontinuation.